**Quick one: which endpoint does the ZDR and HIPAA eligibility for no-thinking Claude requests cover?**

It covers `/v1/messages`, the Claude Messages API endpoint, when the request carries the `thinking` parameter. Turning off thinking, which makes a supported model such as Claude Haiku 5.5 or Claude Sonnet 5.5 answer without reasoning first, is eligible for HIPAA readiness and for zero data retention (ZDR). The ZDR eligibility has a condition: restrictions apply to Covered Models, so check whether your model is on that list. The HIPAA eligibility has an exception of its own. Thinking titles aren't HIPAA eligible, and a HIPAA-enabled organization that sends the `thinking-display-titles-2026-12-01` beta header receives a 400 error.